The deploy script for a bicycle-rental support bot ends with a to-do comment: flush whatever the API remembered of the old pricing sheet. The developer also notices that reuse lapses during quiet afternoons, when customers write twenty minutes apart.

Claude API prompt caching offers no way to clear the cache manually, so the to-do can be deleted. Cached prefixes expire automatically after a minimum of 5 minutes of inactivity, and a request containing the new pricing sheet no longer matches the old entry, since only identical prompts can access a cache.

The afternoon lapses come from the same clock. The default minimum lifetime, or TTL, is 5 minutes, refreshed each time the cached content is used. A twenty-minute gap outlasts it. When 5 minutes is too short, Anthropic offers a 1-hour cache TTL, whose writes cost 2x base input tokens.